**Q: I keep seeing "Strand AI" in the Claude marketplace. What is it?**

Strand AI is a company that builds AI models to predict missing biological readouts from data researchers already have. The idea is that a lab holds one kind of measurement and wants another it never collected, and a model infers the second from the first. Strand AI offers a connector for Claude, listed in the Claude marketplace, whose stated purpose is to "Predict spatial proteomics from H&E histology slides." Spatial proteomics here means protein-marker information mapped to locations in tissue, and H&E slides are the routine histology slides it starts from. The connector is for research use only and is not for clinical or diagnostic procedures.